For up to about three weeks, an encrypted copy of a website password can persist after you remove it from Claude, replace it with a new one, or let it expire. The copy lives in the encrypted backups that Anthropic makes of the saved logins database, which allow the data to be restored in the event of an outage. Saved logins, the beta feature that lets Claude sign in to sites for you, is gradually reaching US users on Pro, Max, and Ultra plans.